**Q: I assumed the model and permission mode are fixed once `query()` starts in the TypeScript Agent SDK. Do I have to restart the session to change them?**

No restart is needed if the session uses streaming input mode. The `Query` object returned by `query()` has `setModel()` for the model and `setPermissionMode()` for the permission mode, and both are available only in that mode.

```typescript
await q.setPermissionMode("default");
await q.setModel("default"); // back to Claude Code's default model
```

Giving `setModel()` either `undefined` or the string `"default"` resets the session to Claude Code's default model. A model change can also alter permissions: when the session is in `auto` mode and the new model doesn't support auto mode, the session changes to `default` mode.